# Briefing: tokens and OAuth errors in the partner-built Zoom plugin

**What the plugin is.** Anthropic's `knowledge-work-plugins` GitHub repository contains a partner-built Zoom plugin for Claude. According to its README, the plugin helps choose the right Zoom surface, shape implementations, debug failures, and route into the right Zoom references without making the user read the whole doc tree first.

**Where tokens come in.** The plugin bundles Zoom MCP connectors, which are defined in `.mcp.json`. Before the bundled MCP servers are used, bearer tokens have to be exported for whichever Zoom surfaces Claude should use:

```bash
export ZOOM_MCP_ACCESS_TOKEN="your_zoom_user_oauth_access_token"
export ZOOM_DOCS_MCP_ACCESS_TOKEN="your_zoom_docs_mcp_access_token"
export ZOOM_WHITEBOARD_MCP_ACCESS_TOKEN="your_zoom_user_oauth_access_token"
```

The placeholders for the first and third variables call for a Zoom user OAuth access token, while the second calls for a Zoom Docs MCP access token.

**What the plugin says about OAuth errors.** Among the troubleshooting files of the plugin's OAuth skill is `token-issues.md`, titled "Token Issues". It places the common Zoom OAuth error codes in the range 4700-4741. That range is the only error information on the page, which lists no causes or fixes of its own.

**Where the detail is kept.** For the complete error reference, Token Issues sends the reader to `references/oauth-errors.md` in the same OAuth skill, and it advises consulting that documentation for specific error details. The two files therefore divide the work: `token-issues.md` names the common range of 4700-4741, and `oauth-errors.md` is the place to look up a particular error.